**Q: What's the risk if Terraform wipes the guest setting on a Claude Tag channel?**

The setting is `guest_policy`, which controls what Claude does in a channel while a Slack guest is in it. On the `anthropic_beta_claude_tag_slack_channel` resource of the Anthropic Terraform provider, clearing a `guest_policy` of `restrict` can let Claude answer in the channel while a Slack guest is present.

Clearing can happen without a deliberate step. If `settings` leaves `guest_policy` out, Terraform clears the stored value so that it is inherited, and this includes the first apply on a channel that was already set up, where the plan does not list the change. The old value cannot be restored, so add the stored policy to `settings` when you want to keep it.